Lars runs a nightly batch job written in C#, and its trace view has become crowded with entries from the Anthropic client that he never reads. He has been filtering them out by hand in the dashboard and would rather stop them from being produced.

Those entries are spans, records of individual operations, from the native OpenTelemetry tracing that version 0.2.0 of Anthropic.GoogleCloud added on 2026-10-14. Anthropic.GoogleCloud is the Google Cloud package of the Anthropic C# SDK. That release offered two ways to disable the tracing, and either one was enough. The first was to initialize the client with this setting in code:

```csharp
OpenTelemetry = false
```

The second was to set this variable:

```
ANTHROPIC_OPEN_TELEMETRY=false
```

Lars chooses `ANTHROPIC_OPEN_TELEMETRY=false` for the batch job, since it spares him from editing the code that creates the client.